**Q: I haven't hooked up a CRM, a payment tool or anything else yet. I assume growth-pulse in Anthropic's Small Business plugin is useless to me until I do?**

That assumption is mistaken: zero connectors is a supported path. When nothing is connected, the skill tells Claude to say so plainly rather than stalling, and to ask for exports. The examples it gives are a CRM deal export, a sales report and an ads performance CSV. Claude then builds the same pulse from those files, meaning the one-page report on whether growth is working and what to do this week. You can start by exporting whichever of those files you have.